The deductible is the only thing separating the two totals that the desk assistant computes in the desk_agent eval, the test set behind the latency cookbook in anthropics/claude-cookbooks. Both totals add payable towing and payable rental to a vehicle amount. Taking that vehicle amount before the deductible gives gross indemnity, while taking it after the deductible gives amount payable. The invented Acme Insurance manual sets out both definitions in step 9.8 of its desk settlement procedure.